# Invoice walkthrough: US Data Zone Standard in Claude in Microsoft Foundry

An Azure bill for Claude in Microsoft Foundry shows one line, measured in Claude Consumption Units (CCUs) at $0.01 each. Anthropic rates token usage at standard per-model prices and then converts it. Rebuilding that line means knowing the deployment type.

A deployment hosted on Azure can use the US Data Zone Standard type, which keeps inference within the United States. It corresponds to `inference_geo: "us"` on the Claude API and carries an identical 1.1x multiplier.

The arithmetic below uses Claude Sonnet 5.6 list rates and no negotiated discount.

| Category | Tokens | Rate per million | Standard cost |
| --- | --- | --- | --- |
| Input | 10M | $2 | $20 |
| 5-minute cache writes | 2M | $2.50 | $5 |
| Cache reads | 50M | $0.10 | $5 |
| Output | 3M | $10 | $30 |
| Total | | | $60 |

The write rate is 1.25x base input, the charge for storing prompt content in a cache valid for 5 minutes, and it saves money after one read. A cache valid for 1 hour would cost 2x, or $4, and saves money after two reads. The $0.10 read rate is specific to Sonnet 5.6 and 5.5, since read prices differ by model.

All four rows take the 1.1x, cache writes and reads included, so $60 becomes $66, or 6,600 CCUs. On Claude Haiku 5.5 the multiplier would also cover the higher rates for prompts over 100,000 tokens.

This reflects a general rule of Claude pricing: caching multipliers stack with data residency pricing and the Batch API discount, and caching and residency multipliers both apply on top of fast mode prices.